With the Tool Runner (beta) in the Claude SDKs, the JSON schema for a tool's inputs is generated from code the developer has already written. What it reads depends on the language:

- Python: function signatures
- TypeScript: Zod schemas
- Java: annotated classes
- Go: `jsonschema` struct tags
- Ruby: `BaseTool` subclasses

In these five languages there is no need to write the tool's schema by hand. PHP is not on the list, because its `BetaRunnableTool` wraps a run closure around a hand-written schema.